A rep's sequence-send figure in a Common Room team report runs lower than an `actions` count because it counts distinct contacts. It comes from `records` grouped by `["rep"]`, with `filters.repMetrics: ["recordsAddedToSep"]` and the sequence destinations given as `sepDestinations`. Two dates listed for each rep are not restricted to the query window: `lastActionedAt`, the most recent action, and `lastActiveAt`, the most recent page view. Both points are documented in the Common Room plugin's manager-report skill.